**Q: I came across something called Opus Growth in the Claude marketplace. What is it?**

Opus Growth is a plugin listed in the Claude marketplace for managing online advertising by chatting with AI. Its listing names nine ad platforms that it manages: Google Ads, Meta Ads, Microsoft Advertising, TikTok Ads, LinkedIn Ads, ChatGPT Ads, Apple Ads, Snapchat Ads and Reddit Ads. The listing page offers an "Add to Claude" button. A marketer with accounts on several of those platforms would work with them through a conversation, giving instructions and asking questions in ordinary language.